**Q: New here. What's the point of the Files API when I can just include my document in the request, and is there a catch?**

The point is to stop sending the same content over and over. With the Claude Files API, you upload a file once to Anthropic's secure storage and receive a unique `file_id`. Later requests reference that ID, as many times as you like, with no re-upload. It's a create-once, use-many-times approach.

The catch is that the file stays stored. Files are retained until you explicitly delete them or until they reach their configured expiration. For that reason, the Files API is not eligible for zero data retention (ZDR).